A user may want to know about their organization's policies, a technical decision it made, its documentation or its knowledge in general. A user may also say outright that something should be looked up in Stack Internal. Either situation calls for searching Stack Internal, according to the description of one component in Stack Exchange, Inc.'s Stack Internal plugin on the Claude marketplace. That component is named `search`.